Prospecting, deal acceleration and renewal are the motions to which a Claude user can have contact recommendations tuned, with the ranking done by machine learning (ML). That user can also look for lookalikes of their best customers and keep any set of results as an audience for activation. The audience is saved in ZoomInfo, whose connector for Claude provides all three capabilities according to its marketplace listing.